A patent-summary tool gives readers a switch for showing source references, and flipping it toggles citations in the Claude API request. The developer wants to know what that switch does to prompt caching, given a large set of tool definitions, a long system prompt and a growing conversation.

Of the three cache tiers (tools, system, messages), only the tools cache survives. Toggling citations loses the system cache and the messages cache. The same outcome follows from toggling web search, changing `speed`, or editing the top-level system prompt content.

Flipping the switch late in a chat therefore loses the cached system prompt and the whole cached history. Choosing the setting when the conversation starts and holding it steady avoids the loss. Check `cache_read_input_tokens` in `usage` afterward to confirm that reads keep growing.